**Claude for Government release 2026.08.26.1: screen reader support in the Admin Console**

Release 2026.08.26.1 of Claude for Government improved screen reader support in the Admin Console in three ways. Dialog options, repeated buttons, and usage meters began to be announced with distinct names. Every page received its own browser title. The setup wizards started moving keyboard focus to the new step's heading whenever the step changes.